Sofia writes a hook on her MacBook meant to log every time Claude Code searches the codebase. She matches the two built-in search tools by name, runs a session, and the log stays empty.

Claude Code does have two search tools. `Glob` finds files based on pattern matching, for example locating all test files by name, and `Grep` searches for patterns inside file contents. Both are absent by default on macOS, Linux, and WSL. On Sofia's Mac with default settings, Claude has neither tool to call, so a hook matcher for `Glob` or `Grep` has nothing to catch. The same applies to a teammate on a Linux workstation or on Windows through WSL. Before she relies on those names in hook matchers, permission rules or subagent tool lists, she should check that the tools are present on the platform in question.